# Reply to a colleague: "Why does my admin key get 403 on Safety Cases?"

Hi Priya,

You said that the Console Admin API key in `ANTHROPIC_ADMIN_KEY` gets a 403 when your script lists Safety Cases on Claude Platform. The call goes to the Safety Cases API, the beta part of the Compliance API for the cases that Anthropic sends us. A 401, 403, or 404 on that call all say the same thing: this key can't list Safety Cases.

Start with the cheap check and confirm that the entire key made it into the variable.

Next, look at when the key was created. Access is given only to keys created while the API is available to the organization, and an older key never acquires it. A key from a test organization doesn't get it at all. There is a second timing trap: if the organization has joined a parent organization since the key was made, that key has lost access, and 403 is the symptom.

The next step is to have an organization admin create another Console Admin API key and try again. The admin has no scopes to pick, because `read:compliance_review_cases` and `write:compliance_review_cases` are added automatically. If the fresh key also returns 403 or 404, the API isn't available to that organization.

One request while you experiment. Every Console Admin API key created while the API is available can reach Safety Cases, so we limit who creates and holds these keys. Please delete any that you end up not needing. Teams on AWS and Google Cloud take similar care, since their Safety Case IAM actions and permissions cover every workspace.

Thanks,
Marco